A new hire at a podcast-transcription company joined the Claude Platform organization as a developer, yet cannot get into the newly created area for the summarizer project. The CTO and the finance manager both got in without anyone inviting them.

The area is a workspace, a division of the organization with its own members, and access depends on organization role:

- Organization admins automatically hold the Workspace Admin role in all workspaces.
- Organization billing members automatically hold the Workspace Billing role.
- Organization users and developers must be added to each workspace by hand.

The CTO is an admin and the finance manager is a billing member, which explains their access. The fix for the new hire is a manual addition to the summarizer workspace, repeated for any other created workspace they need. The default workspace differs: it has no member list, and access follows the organization role.